An agent built on Claude Fable 5 maintains the codebase of a warehouse inventory system and keeps notes between runs. After a month the notes folder is a mess: three versions of one tip, copies of things already in the repository, and advice that later proved false.

The remedy is a prompt that sets rules for the memory system, meaning the notes Claude Fable 5 writes and later references:

```text
Store one lesson per file with a one-line summary at the top. Record corrections and confirmed approaches alike, including why they mattered. Don't save what the repo or chat history already records; update an existing note rather than creating a duplicate; delete notes that turn out to be wrong.
```

Each symptom has a matching rule. Duplicates become updates, repository content is skipped, and wrong notes get removed. Successes are saved alongside corrections, each with its reason.